**Mapping allow and block entries to Claude Tag event values**

*I wrote an enum for Claude Tag rule events with `allow` and `block`. A colleague flagged it in review without saying why. What's wrong?*

The second value is wrong. A block entry appears in Activity Feed rule events with `action` set to `deny`, so a `block` member would never match anything. Your `allow` member is right, since an allow entry reports `allow`. The enum also needs a third member, `require_approval`, for an entry that requires approval. These values appear on `ccr_agent_proxy_rule_created` and `ccr_agent_proxy_rule_updated`, the events that describe a Bundle's domain entry after it is added or changed. The Claude Tag API is in beta and open only to Claude Enterprise organizations.